**Stopping the browser from popping up on every publish**

Marisol builds sales dashboards with Claude Code on a single laptop screen. Each time Claude publishes a new page for her, a browser window opens over her terminal, and she has to switch back before she can type the next request.

Those published pages are artifacts, and Claude Code opens the browser automatically when a new one is published. The environment variable `CLAUDE_CODE_ARTIFACT_AUTO_OPEN` controls that step, and the value `0` turns it off. On macOS, Linux or WSL she sets it before launching:

```bash
export CLAUDE_CODE_ARTIFACT_AUTO_OPEN="0"
claude
```

A variable exported in the shell lasts only for that terminal session. To keep it for every session, she can add the `export` line to `~/.zshrc` or `~/.bashrc`, or place the variable under the `env` key of `~/.claude/settings.json`.